**Q: Suppose dozens of products are running low at once. In what order does StockPilot's reorder-policy skill tell Claude to deal with them?**

The skill, from Anthropic's StockPilot workshop in `anthropics/cwc-workshops`, sorts at-risk SKUs by tier, then by ascending days of cover within a tier:

1. Stockouts, with `on_hand = 0` at any warehouse, always come first.
2. SKUs that will stock out before a purchase order arrives (`days_of_cover < lead_time_days`) come next, to be expedited or transferred.
3. Top-100 sellers below their reorder point follow.
4. Routine replenishment covers everything else below reorder point.
5. SKUs trending toward reorder are noted only, with no action.

Within any one tier, the SKU with the fewest days of cover is handled first.